The Model Context Protocol (MCP), an open protocol linking LLM applications with external data sources and tools, gives applications a standardized way to do three things. First, they can share contextual information with language models. Second, they can expose tools and capabilities to AI systems. Third, they can build composable integrations and workflows.